A key report for a sheet-music marketplace crashes partway through. The Python script assumes that every Claude key names a person, and it breaks on the first key that names nobody.

In Admin API responses, the `principal` field gives the identity that a key acts as, and it takes three forms:

* Personal key: `{"type": "user_actor", "user_id": "user_..."}`
* Service account key: `{"type": "service_account_actor", "service_account_id": "svac_..."}`, where a service account is a non-human identity
* Workspace key: `null`

A `null` principal is therefore expected and marks a workspace key. The report needs a branch for it:

```python
client = anthropic.Anthropic()

for api_key in client.organization.api_keys.list(limit=10):
    if api_key.principal is None:
        print(f"{api_key.id}: workspace key")
    else:
        print(f"{api_key.id}: {api_key.principal}")
```

For the remaining keys, `type` tells which ID field is present: `user_id` for people and `service_account_id` for service accounts.